**`ttlMs` and `refreshBefore` in MCP webhook subscriptions**

`ttlMs` and `refreshBefore` are the two fields that set how long a webhook subscription lives in SEP-3415, the Model Context Protocol (MCP) Events Extension proposal (created 2026-10-05, status Final). The client puts `ttlMs` in its `events/subscribe` request as a suggested lifetime. The server answers with `refreshBefore`, and that answer is authoritative.

```jsonc
// request params (excerpt)
{ "name": "incident.created", "ttlMs": 3600000 }
// response (excerpt)
{ "refreshBefore": "2026-02-19T16:30:00Z" }
```

Every webhook subscription goes through this negotiation when it is created.